A `prices` entry in `_state.json` supplies rates for any model that the full viewer of a `/claude-api build-eval` report lacks in its built-in price table. It maps each model id to an input and an output rate:

```
prices: {model_id: {in, out}}
```

These rates feed the derivation of cost for the Claude app's eval. In that cost recipe, cache writes are charged at 1.25× the input price. Cache-read pricing differs by model.